Shutdown cleanup is the final part of an async tool loop, a Claude Messages API loop that runs slow tools in the background and delivers their results later. It has two jobs. First, it adds to `messages` any final results that the loop never sent. Second, it stops the work behind each call still running and records a `failed` result for that call. The cleanup runs however the loop ends, including after a failed request or an error during a wait. It makes no API request, so its results count only when `messages` is saved and the conversation is sent again later.